Rung 2 of the hours ladder in Anthropic's Claude for Manufacturing `quote-build` skill is closed-job actuals: setup and run hours from closed production work orders for the part and operation, marked `actuals_confidence: recorded`, with each work order named. Actuals that the backflush check flagged `probable_standard` do not qualify, because they may be the routing standard posted under a work order number. They are shown with their `confidence_reason` and ranked below a geometry-derived estimate and above first principles. Where the standard they echo belongs to a superseded routing, the skill says that too.